**Q: Our analysts ask question after question about the same pile of documents. Is there a Claude Managed Agents pattern that avoids re-reading everything each time?**

The `knowledge-wiki/` quickstart in Anthropic's claude-quickstarts repository is built for that case. It distills a document corpus once into a knowledge wiki, which is a versioned memory store. The distillation is one dynamic workflow run made up of extractors, a resolver, analyzers and an organizer.

Repeated analyst questions are then answered from the wiki instead of the documents, at a lower per-question cost, and every fact carries `[source | as-of]` provenance. The worked example is a real M&A data room: the 2024 Squarespace / Permira take-private, fetched from public SEC EDGAR filings.